Wen's mobile app repository has two kinds of clutter: a huge `node_modules/` folder that git ignores, and a third-party SDK copied into `vendor/` and committed. He was about to write blocking rules for both.

Only the second needs them. Claude Code's content searches respect `.gitignore` by default, so paths listed there, such as `node_modules/`, `dist/`, and `build/`, already stay out of search results.

Checked-in paths, such as a vendored SDK or committed generated code, get no such treatment. For those, Wen adds `Read` deny rules, entries in `permissions.deny` that block Claude from opening matching files:

```json
{
  "permissions": {
    "deny": [
      "Read(./**/vendor/**/*)"
    ]
  }
}
```

The rule covers Claude's built-in file tools. A Bash search such as `grep -r` over a directory containing denied files still includes them in its output.